After an entity's annual report or similar filing goes in, four fields in the compliance tracker need changing: `last_filed` takes the filing date, `last_fee` takes the amount paid, `status` becomes `current`, and `last_updated` in the metadata is refreshed. The attorney supplies the filing, date and fee in plain words, and Claude is directed to make the edits. The command for this is `/corporate-legal:entity-compliance --update`, the manual update of the entity-compliance skill in the corporate-legal plugin of `anthropics/claude-for-legal`.